Can a Claude configuration return after a cost search has ruled it too expensive to test? Yes. The ruling came from an estimate of cost, and measured estimates have been off in both directions. When the projections recalibrate, a model tier and effort pairing that was passed over is let back in as a candidate for the eval. The model × effort walk treats cost-based pruning this way throughout, under the name calibrated deferral.